Attio's listing in the Claude marketplace closes its description by stating what the integration is for. It reads: "Make Attio a seamless part of your AI workflow, so you can manage relationships and close deals faster without switching tools." Attio is a CRM (customer relationship management system), and the sentence is the listing's own statement of the integration's aim.